For an internal research assistant, Yuki needs her backend to open a new agent session, fetch it later by its ID, and change it along the way. She expected the change to need a PUT or PATCH request.

The Anthropic Python SDK manages Managed Agents sessions through the beta resource `client.beta.sessions`, which has one method for each of those steps.

```python
session = client.beta.sessions.create(**params)
session = client.beta.sessions.retrieve(session_id)
session = client.beta.sessions.update(session_id, **params)
```

In the snippet, `client` is the SDK client and `params` holds the request parameters. `create` sends POST `/v1/sessions`, and `retrieve` sends GET `/v1/sessions/{session_id}`. `update` uses POST as well, addressed to `/v1/sessions/{session_id}`. Because each of the three calls returns a `BetaManagedAgentsSession`, Yuki can pass any of the results to the same display code.